Priority Tier requests, meaning those made under a Priority Tier commitment, are treated differently by the two endpoints of Claude Platform's Usage and Cost Analytics API (beta). On `/v1/organizations/analytics/usage` they are counted and carry `service_tier: "priority"`. On `/v1/organizations/analytics/cost` they contribute zero token cost. The fee for the commitment itself isn't part of this data, so neither endpoint shows it.